Four values are valid for `files.store.backend` (`CMA_FILES__STORE__BACKEND`) on a self-hosted Claude Managed Agents server: `azure`, `gcs`, `s3`, and `directory`. The value says where the server keeps the contents of files, and the Files API is off when the setting is absent, since it has no default. `azure`, `gcs`, and `s3` need `store.backend: postgres`. `directory` doesn't carry that requirement, but it's for servers on one host.